# Linked billing vocabulary

The terms below belong to Linked billing, the beta feature of Claude Platform OAuth that lets customers pay for an app's Claude API usage through their own Claude organization.

**User profile.** A record in your organization that represents one customer. Linking ties the customer's Claude organization to it.

**Billed organization.** The organization whose account pays for a request. It is the customer's when your app bills a customer, and your own when another company's app bills you. Credit purchased in the Claude Console for that organization can cover the request, though not all credit can. With invoiced billing, the organization is invoiced.

**Endpoint that can bill a customer.** Either the Messages API at `/v1/messages`, unless the request uses billable code execution, or OpenAI SDK compatibility at `/v1/chat/completions`. Message Batches and Claude Managed Agents can't bill a customer. Requests for further endpoints go to Anthropic support.

**Limited to billing customers.** A restriction that Anthropic places on some organizations that pass Claude API access on to their customers. Such an organization has to bill each model request to a linked user profile and has no option to pay for requests itself. Questions about the limit go to Anthropic support or your Anthropic account team, if you have one.

**`linked_billing_required`.** The error with which the Claude API refuses a limited organization's model request when it doesn't bill a user profile.

**Testing.** An OAuth app status. For a limited organization, it is the only status in which requests can bill a user profile linked to the organization that owns the app. In every other status, those requests are refused with `linked_billing_required`.